The `name` field in `manifest.json` has to be unique for a custom desktop extension in Claude Desktop. When an Owner or Primary Owner of a Team or Enterprise plan uploads a custom extension as an MCP Bundle (MCPB, a .mcpb file) through Organization settings > Connectors > Desktop, its `name` must not overlap with any existing MCPB. Every distinct MCPB or desktop extension needs a name of its own.